**What a `--transform` path runs against**

`--transform` takes a GJSON path, an expression for selecting parts of JSON, and the `ant` CLI applies it to the Claude API response before printing. On a list endpoint the target is every item in turn, not the envelope that wraps them. `--format raw` is the exception, where the path applies to the envelope.

```bash
ant beta:agents list --transform "{id,name,model}" --format jsonl
```

Each output line describes one agent (a beta resource) with three fields:

```jsonl
{"id": "agent_011CYixHhtUP...", "name": "Coding Assistant", "model": "claude-opus-5-6"}
```